**Found `o-xxxxxxxxxx` in `customer-bucket-setup.tf`. Do I just fill that in and tweak a few things before applying?**

Don't deploy that copy at all. The placeholder stands in for Anthropic's AWS organization ID and marks the reading copy from Anthropic's documentation. For a real Enterprise Frontier Safeguards (EFS) bucket, take the file that the Claude Console gives you and apply it as it is, with no edits.

You need Terraform 1.5 or later, AWS provider 5.x or 6.x (up to 6.75.0), and credentials for the AWS account that will own the bucket. Give each bucket its own directory containing only that file, and read every plan before you apply it.